`done` is a flag in the payload of the `caption-message` event in the Zoom Video SDK for Web. According to the live transcription guide in the Zoom plugin from Anthropic's knowledge-work-plugins repository, `done=false` marks an interim result that is still updating, and `done=true` marks the final transcription. In the example, the two helper functions are the app's own display code.

```javascript
client.on('caption-message', (payload) => {
  const { displayName, text, done } = payload;
  if (done) {
    addFinalTranscription(displayName, text);
  } else {
    updateInterimTranscription(displayName, text);
  }
});
```